`items.resources` is a read-only list in the `anthropic_beta_deployments` data source of the Anthropic Terraform provider. It describes the resources attached to sessions created from a deployment, and it echoes the input minus write-only credentials. Each entry takes one of three nested attribute types:

```
items.resources.file
items.resources.github_repository
items.resources.memory_store
```

The first refers to a previously uploaded file, the second to a GitHub repository, and the third to a memory store.